**Q: My hook script has one big `if` with several conditions joined by `||`. Am I right that these can all go into a single prompt as a numbered list?**

Yes, that is the approach shown in the plugin-dev toolkit's hook migration guide for Claude Code plugins, under the name "Multiple Conditions → Criteria List". The bash form in a command hook looks like this:

```bash
if [ condition1 ] || [ condition2 ] || [ condition3 ]; then
  echo "Invalid" >&2
  exit 2
fi
```

For a prompt-based hook, where an LLM evaluates the text, the conditions become numbered criteria with a closing instruction on when to deny:

```
"Check: 1) condition1 2) condition2 3) condition3. Deny if any fail."
```

Here `condition1` through `condition3` are placeholders for your own checks.